**I inherited our Claude Tag setup from another admin. Where can I see which hosts each stored key goes to, and where Claude gets to use it?**

Both answers are on the connector's page. In Claude Tag, a connector gives Claude its own credential for a tool so it can act there from Slack channels, and connectors are managed in **Organization settings > Claude Tag** under **Claude's access**.

On a connector's page, find the **Access from** table. It lists every credential for that connector together with the hosts the credential is sent to. The table's **Used at** column tells you where each credential applies. This table is also a good check right after you add a connector, to confirm the hosts and placement match what you intended.